Ending `messages` with a partly written assistant turn, known as prefill, returns an error on Claude Sonnet 5.6, and so do thinking budgets, forced tool use and sampling parameters like `top_p`. The model also thinks on Messages API requests that didn't request thinking. Text counts as around 30 percent more tokens, at a lower rate per token. These changes apply when migrating from Claude Sonnet 4.5 or Claude Sonnet 4. Code on an even earlier Sonnet model, such as Claude Sonnet 3.7, follows the Claude Sonnet 4 steps.